All models are covered whichever API a developer uses to cache Claude prompt prefixes, so the choice of model has no bearing on the feature's release status. What changes the status is the API itself. The Beta label belongs to prompt caching in Managed Agents, and the Available label belongs to prompt caching in the Messages API.